How much of the Claude bill comes from US-only inference, and how much from global routing? The question arises once some requests set the data residency parameter `inference_geo` to `"us"` and others use `"global"`, the two values currently available for where inference runs. Claude Platform can answer it, since both usage and costs can be tracked by inference geo through the Usage and Cost Analytics API.